A network engineer at a consulting firm notices that some employees sign in to their own private AI accounts from office machines, even though the company pays for a managed workspace. He wants work to stay in the company's version. Claude Enterprise includes two network controls: IP allowlisting and network-level access control. The second one fits his problem directly, because network-level access control prevents access to personal or non-corporate Claude instances from enterprise networks. With it in place, people on the firm's network are blocked from reaching Claude instances that do not belong to the company. IP allowlisting, meaning a list of permitted IP addresses, is the companion control in the same category of Claude Enterprise features.